**What exactly do I collect from a customer once they've made their EFS key? Is it an ARN everywhere?**

An ARN applies to AWS only. What the customer returns for a key under Enterprise Frontier Safeguards (EFS) on Claude Platform depends on where they created it:

- **AWS KMS:** the key's ARN.
- **Google Cloud KMS:** the key's full resource name.
- **Azure Key Vault:** three values, namely the vault URI, the key name and the tenant ID.

They send these details to you, the platform, and you register the key with Anthropic. Before you add it, confirm that the AWS account, Google Cloud project or Azure tenant in those values belongs to the customer, since Anthropic doesn't check who owns a key.